Who performed an analysis is recorded at the technique-document level when instrument data is mapped to the Allotrope Simple Model (ASM), and it is kept out of the individual measurements. That rule is set by the field classification guide in the Bio-Research plugin's instrument-data-to-allotrope skill. For a reviewer, the guide calls for a custom or extension field. For the operator's name, such as "jsmith", it specifies the `analyst` field of `<technique>-document`.